**Q: How does the legal-clinic plugin's student walkthrough wrap up, and what does it send me off with?**

The `/ramp` walkthrough in the legal-clinic plugin, part of Anthropic's claude-for-legal repository, closes with a short recap: you have run an intake, drafted a document and built a research roadmap. All three were practice exercises with a fake client. The closing then sets expectations: "Your first real case will feel similar, except the client is real and the professor is reading your work." Its last step is to point you to the one-page reference card, which you generate with this command:

```
/ramp --card
```